Before a customer of your platform starts working with Claude through your API deployment, there are two things you can put in place. You can think about making an account on your platform a prerequisite for using Claude, and you can make certain the customer knows what uses are allowed. Anthropic lists both steps, account registration and customer understanding of permitted uses, in the Basic tier of its suggested API safeguards.